*We're a small marketing team. How did Section's marketers use Claude?*

Section rolled out Claude for teams to its 25-person staff, and the marketing group built its work around Claude Projects. According to Anthropic's case study, the marketers created a "voice of the customer" repository in Projects by uploading survey data and market research. They then worked with Claude on that material to hone two things: the company's positioning and its ideal customer profile. The rollout to the whole team followed Section's August 2023 experiment of using Claude to prepare for a board meeting.